**Q: Is adding tools to a Claude Agent SDK agent really a big change in answer quality? What difference would I see?**

The guided demo in Anthropic's agent-sdk-workshop repository, a Python agent configured with `claude-sonnet-4-6`, lets you compare directly. Change one line in `config.py` to reach Stage 1:

```python
ENABLE_TOOLS = True
```

Re-run `./workshop demo` with the same company briefing request. Yellow `→ calling ...` lines appear as the agent uses its tools, and the briefing is now grounded in what those tools return. It contains specific dates, dollar figures and recent product launches, all cited.

Follow-ups benefit too. Ask something that needs cross-referencing, such as "who did they hire recently and where did that person come from?", and the agent goes back to its tools.